The cell map in Claude Science is an interactive view of single-cell data. Every dot on it stands for one cell, and the dots are colored and labeled by cell type. Tabs above the map switch the coloring to something else, such as gene or sample. To get a cell map, a user who has added Claude Science attaches the data, for example an `.h5ad` file, and asks Claude which cell types it holds. Exploring the map requires a computer.